Why would a response that follows a `tool_result` contain no thinking block, even though thinking is turned on? On the Claude API this is the expected pattern inside a tool use cycle: Claude answers the returned results with text alone, and thinking resumes when another `user` message arrives. The pattern changes only if interleaved thinking is enabled, which is the capability that allows thinking after tool results come back.